Sports photographers caption their shots through an assistant, uploading from stadiums on crowded mobile hotspots. The developer made follow-up Claude API calls send only new messages, then saw no improvement in a test. The test ran from a data-center machine, and its timer started once each request had gone out.

The change was a message thread, and one of the things a thread removes is the upload of the earlier conversation on calls after the first. A clock started after sending leaves the upload out of the measurement, and a connection other than production's misses it as well.

The corrected test starts the clock before the request is sent and runs over production's uplink, here the photographers' hotspots. It covers whole conversations and keeps prompt caching on in both the threaded and unthreaded versions.